**Did Lotte Homeshopping have to build two-factor authentication itself for its Claude deployment?**

No. According to Oh Ju-young of Lotte Homeshopping, two-factor authentication came built into Sendbird, the messaging platform through which the company deployed Claude, and so did message filtering. Oh Ju-young said in Anthropic's case study: "Unlike other AI services, Sendbird comes with built-in features like two-factor authentication and message filtering by default, allowing us to seamlessly implement the service while meeting the high-security standards required by a large enterprise like ours." The comparison with other AI services is Oh Ju-young's claim, and the features in question belong to Sendbird.